Grace, in-house counsel at a retailer, knows that one company policy no longer matches a changed regulation. She wants suggested wording to start from, but she does not want anything altering the approved document before her colleagues have weighed in.

The skill for this in the `regulatory-legal` plugin, part of Anthropic's claude-for-legal repository, is:

```
/regulatory-legal:policy-redraft
```

It produces a proposed, marked-up redraft of the policy that closes the gap, a gap being a place where policy and regulation have diverged. The plugin's README describes the result as "a first draft for internal review, not a direct edit to source documents." The approved policy therefore stays as it is while Grace circulates the markup. As with every output of the plugin, a lawyer reviews, verifies and decides what to adopt.